Priya works on a small product team and has just cloned the road trip planner quickstart (`managed-agents/roadtrip-planner` in Anthropic's claude-quickstarts repository). Before running anything, she wants to know how the app will prove who she is to Anthropic.

She has two options. The first is to sign in from the command line:

```bash
ant auth login
```

The `ant` CLI and the app share that login, so signing in once covers both. The second option is an API key from platform.claude.com. To use a key, she uncomments `ANTHROPIC_API_KEY` in the project's `.env` file.

One condition applies whichever route she takes: her organization needs Managed Agents access, since the quickstart is a chat built directly on a Claude Managed Agent session.